**New to the clinic here. If a date comes up during an intake interview or while I'm drafting a filing, do I have to retype it all into the deadline tracker?**

Mostly not, since two skills in the legal-clinic plugin (anthropics/claude-for-legal) hand dates off to the `/deadlines` skill. When `/client-intake` surfaces a timeline urgency, such as an eviction notice date, an asylum filing deadline or a hearing date, it offers to run `/deadlines --add` with the fields pre-populated. When a filing draft in `/draft` refers to a deadline, for instance an answer due date or an objection window, it offers to add that deadline as well. Both are offers: the student confirms the details and adds the entry.